**I'm new to Claude Code and keep getting told that my model "is not a recognized model id". What am I supposed to type instead?**

Run `/model` with nothing after it. That opens a picker of the models available to your account, and you can pass the alias or ID shown there. An alias is a short name such as `sonnet`, while a full ID looks like `claude-sonnet-5`.

Your alias might also be one that only a newer Claude Code version supports. In that case, run `claude update` or pass the model's full ID. The full ID isn't a guaranteed workaround: the server can still require a minimum Claude Code version for that model, which shows up as an error saying Claude Code does not support this model.